**Q: A teammate told me that with the Zoom Meeting SDK on Windows, the audio header has to be included ahead of the participants header. Is that right?**

Yes, that matches the Windows Custom UI example in the partner-built Zoom plugin of the anthropics/knowledge-work-plugins repository. Its list of required SDK headers puts `meeting_service_components/meeting_audio_interface.h` before `meeting_service_components/meeting_participants_ctrl_interface.h`, and it marks the audio line with the comment `// Before participants!`.

```cpp
#include <meeting_service_interface.h>
#include <meeting_service_components/meeting_audio_interface.h>          // Before participants!
#include <meeting_service_components/meeting_participants_ctrl_interface.h>
```

If you reorder your includes, keep those two in this sequence, with audio first and the participants controller second.